**"[shell command execution disabled by policy]" in a Claude Code skill**

This text appears where a skill or custom command would have run an inline shell command, written as `` !`...` `` or as a ` ```! ` block. Claude Code substitutes it for commands from user, project, plugin, synced, and additional-directory sources. Two kinds of skill can still run inline shell: bundled ones and those deployed through managed settings. The substitution doesn't happen by default. It comes from the Boolean setting `disableSkillShellExecution` being `true`.

```json
{
  "disableSkillShellExecution": true
}
```